Dmitri wants his Python app to show the checklist Claude keeps while it works on Claude Sonnet 4.6. He listens for the message type with "task" in its name, but what arrives describes a command running in the background.

He is reading the wrong part of the Claude Agent SDK message stream. The task system messages, among them `TaskNotificationMessage` (Python) and `SDKTaskNotificationMessage` (TypeScript), report background tasks such as backgrounded commands and subagents. Todo activity appears as `tool_use` blocks in assistant messages, so inside his `query()` loop he checks those:

```python
if isinstance(message, AssistantMessage):
    for block in message.content:
        if isinstance(block, ToolUseBlock) and block.name == "TaskCreate":
            print(f"+ {block.input.get('subject', '')}")
```

These blocks appear only in sessions that have the task-tracking tools. Claude Opus 4.7, Claude Sonnet 4.6, Claude Haiku 4.5 and earlier models have them by default, and other models need an opt-in.